Where does a Claude Enterprise MCP tunnel's Helm install keep each credential? Your own server certificate is in `tunnel-tls` and your own certificate authority (CA) in `tunnel-ca`. The setup token is in `tunnel-setup`, the connect token in `tunnel-connect`. The CA and server certificate stored by setup are in `mcp-tunnel`. Replacing a connect token or your own CA changes a name, so during removal check `kubectl -n mcp-tunnel get secrets` and adapt this command to the Secrets it reveals:

```bash
kubectl -n mcp-tunnel delete secret mcp-tunnel tunnel-connect
```